**The working directory of a plugin eval run**

The working directory of every Claude Code plugin eval run is empty at the start. `claude plugin eval` begins each run of a case this way, in a fresh session with the prompt from `prompt.md`. You therefore have two options for material the task depends on: include it in the prompt itself, or set up the workspace first.